**Worked Example: Scoring a Hypothetical Retail Chain**

Consider an imaginary chain filling in the readiness matrix from Anthropic's Enterprise AI Transformation Guide for Retail, which scores eight dimensions from 1 to 6.

*Merchandising and planning systems.* The chain's planning is spreadsheet-driven and depends on tribal knowledge, which matches the 1-2 level, so it scores 2. Centralized planning tools with historical analytics would earn 3-4, and AI-augmented demand forecasting with automated replenishment would earn 5-6.

*Peak season resilience.* It has some cloud infrastructure and plans its capacity, the 3-4 description, and scores 3. That is above systems that strain during holidays and scale manually (1-2), but below auto-scaling with proven Black Friday/Cyber Monday performance (5-6).

*Vendor and partner ecosystem.* Key partners are connected and have some API access, so the chain takes a 4. Limited integrations with manual data exchange would be 1-2; an open ecosystem with real-time supplier coordination would be 5-6.

*Store technology readiness.* Legacy point-of-sale (POS) systems with limited connectivity give it a 2. The higher levels are modern POS with basic store analytics (3-4), then connected stores with real-time inventory and associate tools (5-6).

Suppose the remaining scores are 4 for executive commitment, 3 for customer data infrastructure, 3 for omnichannel integration and 2 for brand and content governance. The sum is 2 + 3 + 4 + 2 + 4 + 3 + 3 + 2 = 23.

A total of 23 falls in the 16-31 range, Moderate Readiness. For that band the guide recommends 2-3 strategic pilots in content generation or customer service, started while the chain modernizes its data infrastructure.